*"I'm writing a tool loop in Java with prompt caching on top, so I need classes for text blocks, tool calls, tool results and the cache marker. A coworker swears the caching class is beta-only. True?"*

Your coworker is mistaken. `CacheControlEphemeral`, the type that marks a cached block, is a non-beta class in the Claude API Java SDK. It shares the package `com.anthropic.models.messages` with the content block types you listed:

```java
import com.anthropic.models.messages.CacheControlEphemeral;
import com.anthropic.models.messages.ContentBlockParam;
import com.anthropic.models.messages.TextBlockParam;
import com.anthropic.models.messages.ToolResultBlockParam;
import com.anthropic.models.messages.ToolUseBlockParam;
```

Since all five sit in the non-beta package, they pair with `client.messages()`. The beta path, `client.beta().messages()`, takes its types from `com.anthropic.models.beta.messages` instead.